**Pixels, not a sentence: returning a display capture**

A click can be acknowledged with a short string such as "clicked at (500, 400)". A request to look at the display needs the picture itself. Encode the PNG as base64, wrap it in an image block, and place that block in a list that becomes the result's `content`:

```json
{
  "type": "tool_result",
  "tool_use_id": "toolu_01A09q90qw90lq917835lq9",
  "toolset_name": "computer",
  "content": [
    {
      "type": "image",
      "source": {
        "type": "base64",
        "media_type": "image/png",
        "data": "<base64 PNG>"
      }
    }
  ]
}
```

This is the reply to `screenshot`, one of the member tools in Claude Platform's computer use toolset, `computer_toolset_20260801`. Resize large captures first, since the API doesn't downscale them.